**The multi-window layout skill in Claude's Meta VR plugin is Jetpack Compose only, correct? Our app is React Native.**

No, React Native is covered as well. The skill is `hz-metavrx-layout-sdk`, part of the Meta VR plugin in the Claude marketplace, and it builds multi-window Meta Horizon OS experiences with the MetaVrx Layout SDK in either Jetpack Compose or React Native. Framework selection is in fact one of the topics that the plugin's listing names for it. The others include setup, anchoring, semantic offsets and window promotion. The plugin's Jetpack Compose component library skill is a separate one, `hz-metavrx-ui-set`.